`BetaClaudeTagBundleCredentialAuthParam` describes how a Claude Tag Bundle credential authenticates, with its secret. In Anthropic's beta organization API, a value of this type takes one of four forms:

- `BetaClaudeTagBundleCredentialBearerAuthParam`
- `BetaClaudeTagBundleCredentialBasicAuthParam`
- `BetaClaudeTagBundleCredentialGCPServiceAccountKeyAuthParam`
- `BetaClaudeTagBundleCredentialOAuth2JWTBearerAuthParam`

The names refer to bearer, basic, GCP service account key and OAuth2 JWT bearer authentication.